# True or false? Five claims about Claude Fable 5.2 on the Messages API

**1. "I can still count tokens for a request with `tool_choice: {type: "any"}`, even if I can't run it."**
False. For `claude-fable-5-2`, the token counting endpoint returns a 400 `invalid_request_error` for `{type: "any"}` and `{type: "tool", name: "..."}`, just as a Messages request does. Claude Fable 5 accepts `auto`, `none`, `any` and `tool`; Claude Fable 5.2 keeps the first two.

**2. "A conversation begun on `claude-fable-5` loses its reasoning when it continues on `claude-fable-5-2`."**
False. Claude Fable 5.2 reads Claude Fable 5's thinking blocks. The loss happens in the opposite direction: neither Claude Fable 5 nor Claude Opus 5.5 can read blocks written by Claude Fable 5.2.

**3. "Fast mode requests must carry `fast-mode-2026-02-01`."**
False. Fast mode (`speed: "fast"`) on Claude Fable 5.2 needs no such beta header. Leaving the header in is harmless on the Claude API, where those requests keep working.

**4. "A saved Claude Fable 5.2 conversation can lose its thinking blocks even when the model stays the same."**
True. The API drops Claude Fable 5.2 thinking blocks that a different account produced. Replay a stored conversation through the account that created it, or through an account linked to that one.

**5. "If my request has no `effort` parameter, swapping `claude-opus-5-5` for `claude-fable-5-2` leaves thinking depth as it was."**
False. Effort controls how deeply the model thinks, and the default is `medium` on Claude Opus 5.5 and `high` on Claude Fable 5.2. The request succeeds one level higher. State `effort` explicitly, run your effort sweep again on your own evals, and measure cost and latency afresh. Review the system prompts, skills and other instructions you carry over, too.